The operations director of a call center wants software to answer customer calls with nobody on the line, and she needs her developers to control how each call is handled. Vapi, a North American software startup profiled in a Claude customer case study, is an enterprise platform for building, deploying and managing AI voice agents that handle real customer calls without a human. It is API-native and exposes more than a dozen configuration points, from audio ingestion and endpointing to tool-call structure and fallback logic. That depth exists because the use cases differ so much. The case study cites a healthcare company with strict data residency requirements handling 250,000 monthly patient calls and a labor marketplace screening 50,000 applicants a month. The two have almost nothing in common architecturally, yet both run on Vapi.